A team lead at a travel company is reviewing a junior developer's Claude integration. The tool descriptions read vaguely, sign-in to the upstream service is unsolved, and she wants to know where claims tied to particular versions are tracked.

Three reference files in the `build-mcp-server` skill, Anthropic's entry point for building Model Context Protocol (MCP) servers in the `mcp-server-dev` plugin, match her concerns:

- `references/tool-design.md` covers writing tool descriptions and schemas that Claude understands well. The skill stresses that tool schemas land directly in Claude's context window.
- `references/auth.md` covers OAuth, the auth flows CIMD and DCR, and token storage patterns.
- `references/versions.md` is a ledger of version-sensitive claims, to be checked when updating.

She sends the developer to the first two and bookmarks the ledger.